Where a conversation began determines where to look for it in the Claude Code extension for VS Code. If it began in a different folder, open that folder, because Session history and the sessions list are scoped to the open folder. If it began on claude.ai, check the tab labeled **Cloud** in those lists; versions earlier than v2.1.333 call that tab **Web**.